Aliases for the Claude 4.5 models are shorter names that the Claude API accepts alongside the dated model IDs. Each one points to the most recent dated snapshot for its minor version. For example, `claude-haiku-4-5` resolves to the newest dated snapshot of Claude Haiku 4.5. A model ID such as `claude-haiku-4-5-20251001` is guaranteed to keep the same underlying model for its lifetime, but that pinned-version guarantee does not extend to aliases.